The agent is the reusable definition in Claude Managed Agents, Anthropic's beta harness for autonomous work. It specifies which model to use, the system prompt, the tools, the MCP servers (connections to external tool providers) and the skills. A developer creates it a single time. From then on, each session, meaning each running instance that performs a task, refers to the agent by its ID.